**Five misconceptions about the `claude-api` skill, corrected**

The `claude-api` skill is an Agent Skill that gives Claude current reference material for building with Anthropic's APIs. These beliefs about it are wrong.

**"It exists only inside Claude Code."** Claude Code does include it as a bundled skill, but it is open source. Any environment that supports Agent Skills can install it from https://github.com/anthropics/skills.

**"Any AI library in my imports will wake it up."** The import trigger is specific to Anthropic SDKs: `anthropic` in Python and `@anthropic-ai/sdk` in TypeScript or JavaScript. A file that imports another vendor's AI SDK, OpenAI's for example, does not activate it.

**"It floods the context window with documentation."** The skill spans two surfaces, the Messages API and Claude Managed Agents (beta), across Python, TypeScript, C#, Go, Java, PHP, Ruby, and cURL. Claude does not read all of that. The skill uses progressive disclosure, which means Claude pulls in just the material for the project's language, the surface in use, and the current task.

**"The security subcommand edits my agent."** `/claude-api managed-agents-secure`, part of the skill bundled with Claude Code, is read-only. It checks an agent's settings against the "Secure your Managed Agents deployment" guide. The other Managed Agents subcommand, `/claude-api managed-agents-onboard`, is the one that sets up a new agent, and it does so by interviewing the developer.

**"Every subcommand runs in every Claude Code setup."** `/claude-api customer-zdr-eligibility` writes code that checks which end customers are eligible for zero data retention (ZDR). It needs the latest version of Claude Code. It is not available when telemetry is off, when Claude Code runs through a cloud platform, or when it runs through a Claude apps gateway.